**We retired an old data pipeline that calls the Claude API with a service account key. Its author is still on staff. If I take him out of the organization temporarily, will that kill the key?**

No, the key would keep working and he would lose his membership for nothing. A service account key acts as a service account (`svac_...`), a non-human identity in your organization, and it survives the removal of the user who created it.

Archiving that service account is what makes its keys stop working. Check first whether anything else uses a key from the same service account, since those keys stop as well. If you manage service accounts through the Admin API, note that those endpoints accept only an `org:admin` access token.